Before recommending a meeting-notes tool to the teaching staff, a school's technology coordinator wants to know what actually comes with it. He is looking at Meeting.ai, a plugin in the Claude marketplace for recording, reading, and sharing meeting notes with Claude.

The answer is under "What's included" on the plugin's listing, which shows four skills, each with a description of when it is used:

- `meeting-ai-edit-notes` covers changing notes, renaming a meeting, and combining meetings.
- `meeting-ai-overview` covers questions about what Meeting.ai can do and about a user's meetings and related material.
- `meeting-ai-record-meeting` covers recording, joining, and transcribing.
- `meeting-ai-setup` covers connecting, signing in, authentication errors, and switching workspaces.

With those four names, the coordinator can tell staff which parts of the work the Meeting.ai plugin addresses.